**Letting a slow tool finish before replying to Claude**

With async tools on the Claude Messages API, a program may delay its reply so that a background result can be included. The delay is used when two things are true: every tool call in the response is to `wait`, and some background call is still running. The program then sends nothing until one running call completes or the time limit runs out, whichever happens first. Its next `user` message carries the reply to `wait` together with whatever final results became available. Leaving the `wait` call open in this way is called holding it.